Three of a field rep's bulk actions failed this week, each with a different access complaint, and she doesn't know whom to ask. The contact-actions skill in the Common Room plugin pairs each permission-related failure with its own fix, which Claude includes when reporting results.

When the failure is "Action category not allowed", a workspace admin has to allow that category; the skill places this under Settings > OAuth clients > Allowed actions. When it is "Sender not allowed", she can pick another sender that she is permitted to use. When it is "Permission denied", she needs export permission, which comes from an admin. Two of her three problems therefore need an admin, while the sender problem is one she can settle by choosing differently.